**Q: What am I allowed to put in `inputRequests`, and who picks the key names?**

The server picks them. In the MCP 2026-07-28 specification, `inputRequests` is an optional field of an `InputRequiredResult`, the result a server returns when it needs more input. It is a map whose keys are server-assigned identifiers, and those keys MUST be unique within the scope of the request. Each value MUST be one of three request objects: `ElicitRequest`, `CreateMessageRequest` or `ListRootsRequest`. Here `github_login` is the server's key and the value is an `ElicitRequest`:

```json
{
  "github_login": {
    "method": "elicitation/create",
    "params": {
      "mode": "form",
      "message": "Please provide your GitHub username",
      "requestedSchema": {
        "type": "object",
        "properties": {
          "name": { "type": "string" }
        },
        "required": ["name"]
      }
    }
  }
}
```

The client's `InputResponses` map reuses the same keys for its results.